An AWS IAM role, `arn:aws:iam::111122223333:role/ExampleRole`, appears twice in the sample Managed Agents session on Amazon Bedrock, under different key names. Where it is stored as `arn` beside a `role_id` and `"type": "role_actor"`, the enclosing object is `created_by`. Where it is stored as `role_arn` beside `"type": "aws_role"`, the enclosing object is `execution_identity`. Both objects are top-level parts of the example response from Get Session (Amazon Bedrock), which is a beta endpoint of the Claude API.